The Activity Feed holds the audit trail for Inference hooks, the Claude Enterprise feature that asks an organization's AI security server for allow or deny verdicts. Four kinds of event appear there: configuration changes, denials, circuit breaker trips, and requests that went ahead uninspected because no verdict could be obtained. Each denial record includes identifiers for joining it to the corresponding record in the organization's own system.